**We have a dozen agents on self-hosted Claude Managed Agents and only want risk detection on four. Is it all or nothing?**

You can pick a subset. In the console, open **Risk detection** and click **Turn on risk detection**. The next step lets you choose agents: uncheck the eight that you want to leave out, then click **Turn on for all agents**. That click starts the first check immediately, sending recent session content to your inference provider in calls billed to you, so get the checkboxes right beforehand.

The choice isn't permanent. To add or drop agents later, click **More actions** (⋯) and then **Select agents**.